**Q: What actually happens when I type `/usage-credits` in Claude Code? I have a personal Max plan, and at work I have billing access on a Team plan.**

The result depends on your role. For a Pro, Max, or Ultra subscriber, the command opens **Settings > Usage** on claude.ai in the browser. Its **Usage credits** section lets you turn usage credits on or off and check your credit balance, this month's spend, and your monthly spend limit. Usage credits are what let you keep working past your plan's usage limit.

For a Team or Enterprise member with billing access, the command opens the organization's usage settings, **Organization settings > Usage**, in the browser. Both cases require signing in with the claude.ai subscription through `/login`.